**Spot the bug: four broken Claude API error handlers**

Each fragment comes from code that uses an Anthropic SDK and contains a mistake.

**1. Ruby**

```ruby
rescue Anthropic::RateLimitError
```

The namespace is missing. The Ruby SDK keeps its exceptions in a dedicated errors namespace, so the clause should read `rescue Anthropic::Errors::RateLimitError`. PHP is arranged similarly, with `Anthropic\Core\Exceptions\RateLimitException`, and Java uses the package `com.anthropic.errors`.

**2. TypeScript**

```typescript
if (err instanceof Anthropic.APIError) { /* generic */ }
else if (err instanceof Anthropic.APIConnectionError) { /* network */ }
```

The second branch never runs, since `APIConnectionError` is a subclass of `APIError` in the TypeScript SDK. The correct sequence is `NotFoundError`, `RateLimitError`, `APIConnectionError`, then `APIError`. Swapping in `APIStatusError` is no fix, because TypeScript does not have that class.

**3. C#**

```csharp
catch (PermissionDeniedException) { /* 403 */ }
```

This name belongs to the Java and PHP SDKs. The C# class for 403 is `AnthropicForbiddenException`. Its fellow client-error classes are `AnthropicBadRequestException` (400), `AnthropicUnauthorizedException` (401), `AnthropicNotFoundException` (404), `AnthropicUnprocessableEntityException` (422) and `AnthropicRateLimitException` (429), and each of them also inherits from `Anthropic4xxException`.

**4. Python**

```python
except anthropic.APIStatusError as e:
    ...
except anthropic.RateLimitError as e:
    ...
```

The base class comes first and takes the 429 before the specific clause is reached. Clauses go from the most specific subclass down to the base class. That rule covers Python, TypeScript, Ruby, Java, C# and PHP. Go and Rust are the exceptions to the chain shape; the Go SDK, for example, returns a single `*anthropic.Error` for all non-2xx responses.